# Memo for sign-off: before we accept the Enterprise Frontier Safeguards terms

**To:** Head of engineering
**Re:** Turning on Enterprise Frontier Safeguards (EFS) for the Claude-based coding assistant that we license from a vendor

Anthropic approved the application that we made from the vendor's link. EFS is in beta, and through a vendor the approval covers only our company's internal use. Setup takes place in the Verification Portal at https://portal.anthropic.com, in **Enterprise Frontier Safeguards** under **Programs**. I'm asking for your sign-off because parts of it are one-way for us.

**Choices that we can't reverse ourselves**

- Accepting the terms.
- Linking another of our organizations.
- Selecting **Customer use** for an organization.

**On the usage question.** The portal asked about internal use versus customer use when we linked a cloud account in the application, and changing that answer can take a support request. Setup asks again, this time about how each organization is used. We'll answer with the setup guide's definitions in front of us.

**Readiness.** Setup has us confirm the program requirements in the same step as accepting the terms. Because those requirements can take time to meet, we began preparing for them while the application was under review.

**First action.** Turning on EFS starts with reading what getting access changes. Please read it before you sign, and I'll click **Finish setup** afterward.

**Related scope.** Our teams also send requests to Anthropic directly. No second approval is needed, since this one covers them too. Their setup follows the Finish setup steps on the main EFS apply page.